**macOS default volumes and letter case in memory paths**

macOS volumes are case-insensitive by default. For a Claude Managed Agents self-hosted worker that mounts memory stores (beta), this means two memory paths that differ only in uppercase and lowercase letters collide on such a volume. Anthropic's recommendation for hosts that run the worker is a case-sensitive filesystem, where those paths stay distinct.